**Q: In my `AskUserQuestion` handler (Claude Agent SDK, TypeScript) I planned to return only the user's answers. Claude already knows what it asked, so I can drop the questions, right?**

No, the questions have to go back too. `AskUserQuestion` is the tool Claude calls to ask clarifying questions, and your `canUseTool` callback replies to it with a `PermissionResult`. That result uses `behavior: "allow"`, and its `updatedInput` must contain the original `questions` array next to your `answers` object, because the array is required for tool processing:

```typescript
return {
  behavior: "allow",
  updatedInput: { questions: input.questions, answers }
};
```

Pass `input.questions` through as you received it. In `answers`, each key is the text of a question and each value is the label the user selected or the free text they typed.